# How to add a server from a domain's AI Catalog in the MCP Inspector

These steps apply to the MCP Inspector web client, version 2.21.0 or later. A Server Card is a JSON description of a remote MCP server, and an AI Catalog lists several cards for a domain.

1. Open **Add Servers → Import from Server Card…** and type a bare domain such as `example.com`. The Inspector looks it up at `https://example.com/.well-known/ai-catalog.json`. For a local server, enter the full catalog URL, for example `http://localhost:3000/.well-known/ai-catalog.json`; any URL with that ending is read as a catalog.
2. Press **Fetch** and choose one server. Rows show **Listed by** and **Hosted by**, plus an **Other domain** badge when those differ. Entries for the same remote URL are shown once, and an entry whose card can't be fetched or validated is disabled with its reason.
3. Press **Continue**. This only opens the next step; nothing connects yet.
4. Fill the fields under **URL Variables** and **Headers**. A `*` marks an `isRequired` input, which blocks **Add Server** until filled. An `isSecret` input is masked, also in the preview, and has a reveal toggle. `choices` yields a limited select and `default` a pre-filled field. A fixed `value` is a read-only header marked "(fixed by the card)". A number or boolean `format` yields a number input or switch, converted to the string form the remote expects.
5. Read **Validation** for the schema check, the URL that answered, and warnings such as a card fetched over plain HTTP.
6. Confirm **What will be saved**, which previews the URL and headers exactly as they will be saved and sent.
7. Review **Server name**. Its default is an id derived from the card's name, or the next free one (`weather-2`) if that id is taken. Press **Add Server**.